Maintaining an older web app for a music school's remote lessons, a contractor sees code that draws each student's picture onto a canvas. He wonders whether that is still the way to show a participant on the page.

It is not. According to the Zoom plugin's video-sdk/web skill in Anthropic's knowledge-work-plugins repository, `renderVideo()` is deprecated in the Zoom Video SDK for Web, and `attachVideo()` should be used instead. The newer method takes a user ID and a quality value and returns a VideoPlayer element, which the app then appends to the DOM itself. The `VideoQuality` values are imported from `@zoom/videosdk`.

```javascript
import { VideoQuality } from '@zoom/videosdk';

const videoElement = await stream.attachVideo(userId, VideoQuality.Video_360P);
document.getElementById('video-container').appendChild(videoElement);
```

A call such as `stream.renderVideo(canvas, userId, ...)` should be replaced this way.